A voice assistant for a museum audio guide streams Claude's answer so that speech can start quickly. Now and then the narration stops abruptly, and the developer, whose handler only reads text, can't tell a finished answer from a declined one.

In a streamed Claude API response, the refusal is reported in the `message_delta` event. Its `delta` object carries `stop_reason`, which is `"refusal"`, along with `stop_details`. The stream handler needs a branch for that event:

```python
def on_message_delta(event):
    delta = event["delta"]
    if delta["stop_reason"] == "refusal":
        cancel_queued_speech()
        log_refusal(delta["stop_details"])
```

A refusal can arrive partway through an answer, and anything produced before it is incomplete and should be discarded. For the audio guide, that means dropping queued speech and leaving the partial answer out of saved history.